**Where did last month's agent runs go?**

Marek is handing his aquarium-stocking advisor over to another developer, and the handover note has a blank line: "What is left on the server after a job ends?" He had guessed "nothing."

The advisor runs on Claude Managed Agents, Anthropic's beta agent harness, and his guess is wrong. Each job is a session, a running instance of an agent, and sessions are stateful resources. Their transcripts persist until someone deletes them. For that reason Managed Agents is not eligible for Zero Data Retention (ZDR). One exception exists: self-hosted Managed Agents under Legacy ZDR, where the whole service runs on the customer's own infrastructure.

Marek's note should say that transcripts remain stored, and that the app can delete sessions through the API at any time. Uploaded files are deleted separately.